During code review at a climbing-gym chain, a reviewer notices `beta` in the call path of the class-booking assistant and suggests switching from `claude-sonnet-5-6` to an older model such as `claude-sonnet-4-6` to get a non-beta version of the automatic tool loop.

```typescript
const runner = client.beta.messages.toolRunner({
  model: "claude-sonnet-5-6",
  max_tokens: 1024,
  messages: [{ role: "user", content: "Any spots in tonight's class?" }],
  tools: [classAvailabilityTool]
});
```

Swapping models would not help. This TypeScript SDK helper is the tool runner, which runs tools when Claude calls them, and it is in beta on every model. Changing hosts leaves the status the same: it is beta on the Claude API, Claude Platform on AWS, both Amazon Bedrock offerings, both Google Cloud offerings and Microsoft Foundry. It is also beta for both APIs that support it, the Messages API and Managed Agents.